An epidemiology student needs to check whether a drug's benefit differs between men and women and is unsure which test to plan. The clinical-trial-protocol skill in Anthropic's life-sciences repository tests for a treatment × subgroup interaction in a regression model:

```
Outcome = Treatment + Subgroup + Treatment×Subgroup + [Covariates]
```

The p-value for the interaction term indicates whether the treatment effect differs between subgroups. P < 0.10 is considered suggestive of interaction, a more lenient level than 0.05 because of low power. The skill also calls for forest plots, which show each subgroup's treatment effect with a 95% confidence interval. The effect is a mean difference, an odds ratio (OR) or a hazard ratio (HR). The overall effect appears alongside, so that consistency can be assessed visually.